**`~/.claude/backups/`**

`~/.claude/backups/` is the directory where Claude Code keeps config backup files as of version 2.1.47. Earlier versions placed them in the root of the home directory, and the move was made to reduce clutter there (anthropics/claude-code#26130). Version 2.1.47 also changed the resume picker, raising its initial session count from 10 to 50 for faster session discovery (anthropics/claude-code#26123).